**Checking the record yourself or through an auditor**

An organization that wants to confirm its Access Transparency events for itself can run verification, and it can let an auditor do the same on a sample of events. The auditor needs an API key carrying the Activity Feed scope and uses the same verification procedure. Skipping verification is also allowed, since Anthropic's upkeep does not depend on anyone checking. The signed, append-only record being checked is the transparency log, a beta part of Access Transparency.